`client.beta().organization().apps().project_tag_keys()` is a beta resource in the Anthropic Rust SDK that reads an organization's project tag keys. It has two methods, and both are `GET` requests. `retrieve(ProjectTagKeyRetrieveParams)` calls `GET /v1/organizations/apps/project_tag_keys/{project_tag_key_id}` and returns `BetaProjectTagKey`. `list(ProjectTagKeyListParams)` calls `GET /v1/organizations/apps/project_tag_keys` and returns `Page<BetaProjectTagKey>`. The resource has no method to create, update or delete a key.

```rust
// params: ProjectTagKeyListParams
client.beta().organization().apps().project_tag_keys().list(params).await
// returns Page<BetaProjectTagKey>
```